# Lab exercise: one schema, three compiled languages

**Task.** Express the schema below in the Claude C#, Go and Java SDKs for structured outputs, the Claude API feature that makes a response follow a JSON schema. Target Claude Opus 5.6.

```json
{"type": "object", "properties": {"city": {"type": "string"}}, "required": ["city"], "additionalProperties": false}
```

**C# solution.** Fill a dictionary with values from `JsonSerializer.SerializeToElement`. This property sits on `MessageCreateParams` beside `Model = Model.ClaudeOpus5_6`, and `await client.Messages.Create(...)` on an `AnthropicClient` sends it.

```csharp
OutputConfig = new OutputConfig { Format = new JsonOutputFormat {
    Schema = new Dictionary<string, JsonElement> {
        ["type"] = JsonSerializer.SerializeToElement("object"),
        ["properties"] = JsonSerializer.SerializeToElement(new { city = new { type = "string" } }),
        ["required"] = JsonSerializer.SerializeToElement(new[] { "city" }),
        ["additionalProperties"] = JsonSerializer.SerializeToElement(false),
    } } },
```

**Go solution.** Ordinary values go straight into a map. The field belongs to `anthropic.MessageNewParams`, along with `Model: anthropic.ModelClaudeOpus5_6`, and `client.Messages.New` makes the call.

```go
OutputConfig: anthropic.OutputConfigParam{
	Format: anthropic.JSONOutputFormatParam{
		Schema: map[string]any{
			"type":                 "object",
			"properties":           map[string]any{"city": map[string]string{"type": "string"}},
			"required":             []string{"city"},
			"additionalProperties": false,
		},
	},
},
```

**Java solution.** A builder collects one keyword per call. Hand the finished `outputConfig` to `MessageCreateParams.builder().outputConfig(outputConfig)` and choose `Model.CLAUDE_OPUS_5_6`.

```java
JsonOutputFormat.Schema schema = JsonOutputFormat.Schema.builder()
    .putAdditionalProperty("type", JsonValue.from("object"))
    .putAdditionalProperty("properties", JsonValue.from(Map.of("city", Map.of("type", "string"))))
    .putAdditionalProperty("required", JsonValue.from(List.of("city")))
    .putAdditionalProperty("additionalProperties", JsonValue.from(false))
    .build();

OutputConfig outputConfig = OutputConfig.builder()
    .format(JsonOutputFormat.builder().schema(schema).build())
    .build();
```

**Compare.** All three solutions follow the path output config, then format, then schema. C# wraps values with `SerializeToElement`, Java wraps them with `JsonValue.from`, and Go leaves them unwrapped.

**Extension.** Add nesting, an array and field descriptions, remembering that each new object needs `additionalProperties` set to `false`. Java students can study `StructuredOutputsRawExample.java` in the `anthropic-sdk-java` repository, a larger raw-schema example that covers nested structure, arrays and descriptions.